Running a SQL query, designing a table while tracking migrations, and producing TypeScript types from a database schema are tasks that Claude can carry out against a Supabase backend. The same holds for deploying an Edge Function, pulling logs to debug a problem, and creating or managing a project. All six are listed as key features of the official Supabase plugin for Claude Code.